**Coverage of the operator's tests**

The operator's tests of a workload authorization grant setup try two of the authorization server's checks: `agent_id`, expecting `invalid_grant`, and `scope`, expecting `invalid_scope`. The grants are JWTs signed by a self-hosted Claude Managed Agents deployment. Every untested check needs confirming in configuration. A self-signed grant or client assertion must fail on its signature. The MCP server must answer `401` to a working token with two letters near its end swapped, and `401` again to a valid token for another audience.